After a reorganization, Hannah, an IT administrator, finds a plugin nobody remembers adding and wants to know whom to ask about it.

Her company is on Claude Enterprise, the only kind of organization the Plugins API serves, and the Plugin object's `created_by` field says who created it. It has two shapes. A `user_actor` is a member of the organization, with a `user_id` and an `email_address`. The address may be null, for example when the person is no longer a member. An `api_actor` is an Admin API key, identified by `api_key_id` in the same form the Compliance API activity feed uses. When no creator is recorded, `created_by` is null.

```json
"created_by": {
  "email_address": "user@example.com",
  "type": "user_actor",
  "user_id": "user_01WxYzAbCdEfGhJkMnPqRsTu"
}
```

Hannah checks `type` first, then falls back to `user_id` if the email is missing.